Before writing any integration code, Nadia wants a quick check from her terminal: which of her company's team groups have their own Claude Code configuration? She administers a Claude Enterprise organization and already has her key in an environment variable.

A single curl call to the Claude Code Managed Settings API answers this. It lists the RBAC (role-based access control) Groups that have managed settings, highest precedence first:

```bash
curl https://api.anthropic.com/v1/organizations/claude_code/managed_settings/rbac_groups \
    -H 'anthropic-version: 2026-10-21' \
    -H 'anthropic-beta: ce-claude-code-managed-settings-2026-10-06' \
    -H "Authorization: Bearer $ANTHROPIC_API_KEY"
```

`ANTHROPIC_API_KEY` must contain an organization-level Admin API key with the `read:claude_code_managed_settings` scope. The API is in beta for Claude Enterprise organizations only, and dropping the `anthropic-beta` line, or calling from an organization not enabled for the beta, returns `404`. With no `limit` given, the page size is 20, and each entry is a summary rather than the settings themselves.